The response object of the Claude Messages API has `type` set to `"message"` and `role` set to `"assistant"`. Its `content` field is an array of blocks, and the words of the answer are in the `text` field of a block whose `type` is `"text"`. A cURL call and the `ant messages create` command of the `ant` CLI yield the same fields. An excerpt:

```json
{
  "type": "message",
  "role": "assistant",
  "content": [{ "type": "text", "text": "Here are some effective search strategies..." }]
}
```